The planner agent of the road trip planner quickstart (anthropics/claude-quickstarts), configured on `claude-sonnet-5`, handles a trip request by resolving the parks first through `/parks?q=...` and then planning from what the APIs return. According to the README, it budgets itself to five `curl` calls per question in its sandbox. Each call goes to an allowed host and is authenticated with a key the agent cannot read. The app's "thinking..." status is driven by the `agent.thinking` preview on the session event stream, because the buffered thinking event only lands when thinking ends.